**Outdated answers from Claude Sonnet 5.5 in research and support products**

A support or research assistant built on Claude Sonnet 5.5 may state what is allowed, required, or charged from training knowledge, when a web search would have revealed a change. This happens sometimes on chat and knowledge-work tasks, and it matters most where users rely on up-to-date details. Fixing it begins with an audit of the prompt. Look for language that discourages tool use, for instance "minimize tool calls" or "only use tools when strictly necessary," and delete it.